**When workspace encryption settings can't be read during Skill creation**

The Claude API refuses a request to create a Skill when it is unable to read the workspace's encryption settings. Waiting a few minutes and sending the request again is the recommended handling. On `POST /v1/skills`, the Create Skill endpoint, this case arrives as an HTTP 503 response, and the code in its `error.details.error_code` field is `cmek_context_unavailable`.